**New to Claude Code and on a corporate network. What does "Unable to verify if domain example.com is safe to fetch" want from me?**

That message comes from WebFetch, Claude Code's page-fetching tool, which sends each hostname to `api.anthropic.com` for a domain safety check before it requests the page. `Unable to verify` means the check request failed, timed out, or received another error status, so WebFetch didn't fetch the page. The full text suggests network restrictions or enterprise security policies as possible causes. If your network blocks `api.anthropic.com`, you have two options: allowlist that domain, or skip the check by putting `skipWebFetchPreflight: true` in settings. On versions before v2.1.285, the same message also covered rate-limited checks.